**Q: One bad entry in managed `excludedCommands`. Whole list gone?**

No, provided the machine runs Claude Code v2.1.283 or later. For a list in the managed `sandbox` block that sits outside `credentials`, such as `excludedCommands` or `network.allowedDomains`, Claude Code drops the invalid entry and keeps the rest of the list. The valid entries beside the bad one go on applying.

The list is lost entirely in two situations: when its value isn't an array, for example a single string where a list belongs, and when none of its entries is valid. In either case it doesn't apply at all. On versions before v2.1.283, an invalid value outside `credentials` drops every `sandbox` field except `credentials`.